`skill-creator` is a skill inside the skill-creator plugin of Anthropic's GitHub repository anthropics/claude-plugins-official, defined in `plugins/skill-creator/skills/skill-creator/SKILL.md`. It creates new skills, modifies and improves existing ones, and measures skill performance. Its own description names the occasions for using it: when users want to create a skill from scratch, edit or optimize an existing skill, run evals to test a skill, benchmark skill performance with variance analysis, or optimize a skill's description for better triggering accuracy.